**Code review: Azure Key Vault body for Create External Key**

The pull request adds a JSON body for the Claude API endpoint `POST /v1/organizations/external_keys`, which creates a CMEK (customer-managed encryption key) config. It registers the organization's own key, stored in an Azure Key Vault named `example-vault`. The team has no app registration of its own.

```json
{
  "provider_config": {
    "type": "azure",
    "key_name": "claude-key",
    "vault_uri": "example-vault",
    "client_id": "<some application ID>"
  },
  "geo": "eu",
  "display_name": ""
}
```

**Missing `tenant_id`.** An Azure config needs four fields: `type`, `key_name`, `tenant_id` and `vault_uri`. The Azure AD tenant ID is absent. `key_name` is fine, since it should be the name of the key within the vault.

**`vault_uri` is not a URI.** The field expects the Key Vault data-plane URI, shaped as `https://{vault-name}.vault.azure.net`, or `https://{hsm-name}.managedhsm.azure.net` for the other accepted form.

**Remove `client_id`.** The Azure AD application (client) ID belongs here only with a single-tenant app registration in the customer's directory. Dropping it selects Anthropic's multitenant app.

**`geo` is unsupported.** The data residency geo picks the region in which the key is used, and nothing other than `us` is supported. Set it to `us` or omit this optional field.

**Empty `display_name`.** The name needs at least 1 character and no more than 255. To have no name, omit the field, and the response will report null.

Revised body:

```json
{
  "provider_config": {
    "type": "azure",
    "key_name": "claude-key",
    "tenant_id": "<Azure AD tenant ID>",
    "vault_uri": "https://example-vault.vault.azure.net"
  },
  "geo": "us",
  "display_name": "azure-us-key"
}
```